Late in the month, a car-rental chain's script trims the allowance of its review-summarizing agent from $5 to $2. Most sessions accept the cut, but one answers with a 400 error:

```
budget.max_list_cost must be greater than the session's consumed list cost
```

The developer guesses that limits can only go up. Claude Managed Agents (beta) permits both directions: an update may set `max_list_cost` higher or lower than the current cap. The one condition is that the new value be strictly greater than the list cost already consumed, which is the session's spend at public list rates. The failing session had already used $2 or more, so `"200"` (amounts are in cents) was at or below its consumption.

The script should check the session's `usage.list_cost` first and send only a cap that is at least a cent higher than that reported, rounded figure.